**Q: We have several cloud environments. Which one do I edit so a Claude Tag channel sends OpenTelemetry data?**

Edit the shared environment that is either set as your organization's default or pinned to that channel. Both kinds of change belong there: the network allowlist entry for your collector's domain, and any environment variables such as `CLAUDE_CODE_ENABLE_TELEMETRY` and the `OTEL_*` settings. Environment variables are the route that reaches Claude Tag sessions, since server-managed settings don't configure them. Keep credentials out of those variables, because anyone using the environment can read them. After an allowlist change, send `@Claude !restart` in the channel, as Claude Code's export in a running session won't notice the update.